Keeping certain people out of Claude Code or Cowork cannot be done through seat tiers after a Claude Enterprise organization's Standard and Premium seats become one usage-based seat type, because tiers stop governing tool access. Organizations that need such restrictions are advised to set them up ahead of the migration. The mechanism that admins use for this is role-based access controls, or RBAC.